Who can turn on compliance access for a Claude organization without outside help, and create its keys? An organization admin does this in the Claude Console, a primary owner or organization owner does it in claude.ai, and a parent organization owner does it at admin.claude.com. These are the required roles for setting up the Compliance API, whose self-service path covers Claude Enterprise organizations and those standalone Claude Console organizations that meet eligibility.